A school's worksheet-grading tool moved from a standard-tier Claude model to a high-resolution-tier one. Its 1075×1520 scans are unchanged, but the answer boxes that used to line up are now displaced. The code still converts coordinates as if Claude had seen a 924×1307 image.

Whether Claude resizes an image depends on the model's resolution tier. The scan costs 2,145 visual tokens, calculated as `⌈width / 28⌉ × ⌈height / 28⌉`, or `39 × 55`. A standard-tier model has a 1,568-token budget and shrinks the scan to 924×1307. A high-resolution-tier model has a 4,784-token budget, so the scan fits and is not resized. Its coordinates map directly onto the 1075×1520 original.

The developer removes the fixed conversion and computes the processed size from the limits of the tier in use: 1,568 px and 1,568 tokens for standard, 2,576 px and 4,784 tokens for high-resolution.